An escape-room company uses one stored AI game master for its online hint service. The developer has three needs: start an ordinary run, start a run on a named revision of the game master, and start one run with spookier instructions for a Halloween booking.

The `agent` parameter of `client.beta.sessions.create`, in the Ruby SDK for Claude Managed Agents, has a form for each. A plain ID identifies the agent, and a typed hash also names the version:

```ruby
agent: agent.id
agent: {type: "agent", id: agent.id, version: agent.version}
```

The third is the `agent_with_overrides` form, which overrides the agent's `model`, `system_` or `tools` for that session only. It suits the Halloween booking, since other sessions keep the agent's own settings. All three forms need an agent that `client.beta.agents.create` (or `ant apply`) has already made.